**Why a self-hosted runner rule or volume may stop applying after Claude Code 2.1.329**

Rules and volumes that name a repository's old clone folder stop applying if the repository has unusual characters in its address path. Claude Code 2.1.329 (November 19, 2026) made the self-hosted runner clone such repositories afresh in a new folder while leaving the old clone where it was. That release also handled two host names sharing one owner/name: without relocating any clone, the runner placed the second host's copy in the base folder under `_repos/clones/<host>/`.